`409` on a change request to the Claude Tag API normally comes with a guarantee that nothing you asked for was applied. The beta, open only to Claude Enterprise organizations, makes two exceptions. First, a channel setup request might have set the channel up, which it signals with `slack_channel_set_up_settings_conflict`. Second, a change to a channel's reply mode might have taken effect when that channel is shared across workspaces of a Slack Enterprise Grid. Read the channel to find out which state it's in.